**What route does my backend call to talk to a running agent?**

*I'm sketching an HTTP client by hand for Claude Managed Agents and expected paths like one for messages, one for approvals, one for stopping. How many do I need for input?*

One: `POST /v1/sessions/{id}/events`. The event type says what you are doing:

- `user.message` sends a user message.
- `user.interrupt` interrupts the agent while it runs.
- `user.tool_confirmation` approves or denies a tool call paused for approval.
- `user.custom_tool_result` returns a custom tool's result.
- `user.define_outcome` starts a rubric-graded iterate loop.
- `system.message` appends privileged system-level context for this turn and later ones, on supported primary models only.